A developer building a market research tool splits each report among several agents, some running on a cheaper model than the one in charge. She wants to limit what one report can cost and has started sketching a table of allowances, one row per worker.

Claude Managed Agents (beta) has no place for that table. In a multiagent session, a coordinator agent delegates to other agents, and each runs in its own thread, an event stream with a separate conversation history. The session budget is a single cap that all of those threads draw on together, and per-thread caps do not exist. What each thread consumes is priced at the model that served that thread, so a worker's usage is charged at its own model's price and not the coordinator's. She should size one session budget for the whole report, the coordinator and all of its workers included.